Hookify rule files must be created in the `.claude/` folder of the current working directory, meaning the directory where Claude Code was started, and not in the plugin directory. If the folder is missing, the `/hookify` command tells Claude to create it first:

```bash
mkdir -p .claude
```

Each rule is then written with the Write tool, using the relative path `.claude/hookify.{name}.local.md`.